A token file written owner-only (`0600`) and replaced atomically is adequate on a laptop but not on a server, so `.linear-tokens.json` should give way to a real secret store in production. Running several instances likewise calls for Redis or a database in place of two in-memory structures, the `seenEventIds` Set and the pending OAuth `state` map. The ngrok tunnel is swapped for an actual deployment (Cloudflare Workers and Fly are the examples given), and the Anthropic endpoint subscribes only to the events the code handles. These are the production recommendations of the Linear × Claude Managed Agents bridge guide.